While drawing an architecture diagram for a design review, Mei gets stuck on the word "server". Her company's backend is already a server, and now a second process offering tools has joined the picture. She can't decide whether the piece that talks to those tools belongs in its own box, inside her backend, or inside the tool process.

In the Model Context Protocol (MCP) layout shown in the Claude Academy course "Building with the Claude API", that piece is the MCP client, and it lives inside the application's own server. The MCP server is separate. Mei should draw her backend as one box with the MCP client nested in it, draw the MCP server as a second box, and join the client to the MCP server with a two-way arrow. Communication runs in both directions: the client sends requests, such as listing or calling tools, and gets each result back.